# Questions and Answers: Scripting the QuickDesign CLI

**What does a script receive from a `quickdesign` command?**
The QuickDesign CLI (`@quickdesign/cli`) prints JSON on stdout and sends diagnostics to stderr, so the two streams stay separate. It also returns exit codes for pipelines to check.

**Can the output be made easier to read?**
Yes. The optional `--human` flag pretty-prints it, as in `quickdesign spy brands --search "Kizik" --human`.

**How should the bootstrap command run in CI?**
`quickdesign init --no-auth` is the form intended for CI and scripted setups. The other flags of `init` adjust the rest: `--no-doctor` skips the ffmpeg check, `--no-skill` runs only the doctor check and login, `--skill-only` installs just the Claude Code skill, `--force` overwrites existing skill files, and `--skill-dir` followed by a path sends the skill to a custom folder.

**What competitor data can a script pull?**
The Spy Brands feature queries a competitor ad library for per-brand ads, cross-brand winners and this-week trends. A per-brand query can be filtered by status, sorted and limited:

```bash
quickdesign spy brand-ads <brand-id> --status active --sort most_impressions --limit 5
```

**Can a script produce many ads from one product page?**
Smart Ad Creator accepts a product URL and makes either a single concept ad or, in the mode called Advantage+, 16 concepts fanned out in parallel:

```bash
quickdesign ad-creator advantage-plus \
  --product-url https://kizik.com/products/bowen-black --wait -o ./ads
```

**What ends up in the output folder?**
Each completed concept is written to `./ads` as its own .jpg file, so the folder's contents reflect the concepts that finished.